The environment chosen for a console session on a self-hosted Claude Managed Agents server should be one that a worker is polling. A blank agent's built-in tools, `bash` among them, execute on a worker, and with none available the first tool call waits until a worker runs it. Administrators create environments, and each environment's **Workers** tab in the console shows them its workers.